The owner of a small landscaping company wants to bid on public work, and solicitations keep asking what category his business falls into, how big it counts as, and whether it holds any special status.

Those answers belong in the classification part of the organization profile used by grant-rfp-writer, a skill in Anthropic's Small Business plugin. The profile records NAICS codes for contracting and the NTEE code for nonprofits. It also records the size standard, measured against the relevant NAICS code. Last come any set-aside certifications the organization holds: 8(a), HUBZone, WOSB or EDWOSB, SDVOSB, minority-owned, and state and local equivalents.

As a contractor, he would list his NAICS codes, his size standard and his certifications. The skill gives certifications the most weight, because they cut the eligible universe down to something a small organization can compete in.